A brewery's scheduling agent, built on Claude Managed Agents, is midway through planning the week when the manager asks it to check tank temperatures. Those readings come from an MCP server, a service exposing tools to the agent, that lives on the brewery's private network and wasn't configured when the session began.

Two additions from May 19, 2026 cover the two gaps. MCP tunnels became available as a research preview for connecting to MCP servers in a private network, which addresses reaching the tank server. Separately, Claude Managed Agents gained the ability to update the agent's MCP server and tool configurations associated with an active session. The developer can add the temperature server to the running session's configuration instead of starting the planning over, keeping in mind the research preview status of MCP tunnels.